**Bundled changes and sub-noise changes**

Bundled changes and sub-noise changes are two ways to waste a round of eval hill-climbing on a Claude-powered app. A bundled change stacks several unrelated edits. If the score rises, nobody can tell which edit earned it, and if it falls, nobody knows which to revert. A sub-noise change has a best-case gain inside the eval's noise floor, so the decision to keep or revert it is settled largely by chance. A string of such small changes spends full eval passes without learning anything.